The vendor-agreement-review skill, part of the commercial-legal plugin in Anthropic's anthropics/claude-for-legal repository, forbids a guessed price in approval routing. Its wording to Claude is: "Do NOT silently assume a value and then use the assumed value to drive routing." The reason it gives is that the assumption propagates into the approval call, the decision about who must sign off, and that call is a place where the review shouldn't be guessing.